**Importing configuration and using permission policies in the Enterprise Admin Console**

The Enterprise Admin Console's configuration replaces the configuration of the managed profile that Claude Desktop used before. The first migration step is to import the current configuration file into the console. Settings that differ from one group of users to another go into permission policies. The administrator needs to set in the console every setting that the organization relies on.